**Q: I thought Canva AI was a small beta feature that only a few people could try. Is it actually running at any real scale, and whose model does it use?**

It is far larger than a small beta. The session description for "Inside Canva AI: Architecting an agentic system for tens of millions of users," a talk at Code w/ Claude 2026, says that Canva AI serves tens of millions of users a month. The same description calls Canva AI a fully agentic, conversational platform and says that it leverages Claude, Anthropic's AI model. The monthly figure comes from that session description, which gives it as "tens of millions" and offers no more precise count.